A key holding `read:compliance_org_data` can read the effective settings in force for organizations under a Claude Enterprise parent organization. This Compliance Access Key scope also opens an organization's Security posture in the Compliance API, meaning the current results of most of its security controls along with the attestations that the response shows. To see who made an attestation, the key needs `read:compliance_user_data` as well. With both scopes it reads a user ID, where the endpoint returns one.